Choosing where to run a latency-sensitive workload often starts from the cloud a team already uses. On Google Cloud, Claude Models on Google Cloud comes in Google managed and Anthropic managed versions. AWS users have Amazon Bedrock, Amazon Bedrock (bedrock-runtime), and Claude Platform on AWS. Microsoft Foundry and the Claude API bring the count to seven, and each of these platforms offers Claude Haiku 5.5.